The Anthropic webinar "Claude for Investing Teams" walks through four investing workflows as live demonstrations: deal screening, diligence, portfolio monitoring and reporting. The tools used in these walkthroughs are Claude Cowork and the Office Agents for Excel, PowerPoint, Word and Outlook. The session is available on demand and is aimed at investment professionals who work at private-markets firms.